Monday's planning board at a furniture retailer has a card reading "use our AWS key with Claude", and nobody knows whose name belongs on it. The retailer runs a room-styling assistant on Claude Platform, and its staff use Claude Enterprise.

The work is setting up customer-managed encryption keys (CMEK) with AWS KMS, and the required Claude-side role depends on the product:

- **Claude Platform:** an Organization Admin.
- **Claude Enterprise:** an Owner or Primary Owner.

Picking the right person is not enough, because the organization has to be ready as well. Three conditions must already be met: CMEK is turned on for the organization, the Compliance API is on, and Anthropic has approved the organization for Access Transparency. The card can be assigned to someone holding the matching role once all three are confirmed.